**Renaming a group in Claude Enterprise through the API**

Before renaming an RBAC (role-based access control) Group through the Claude API, check where the group came from. If an identity provider provisioned it, its source type is `"scim"` and the API cannot modify it. The name change itself is sent as a `POST` to the group's own path:

```http
POST /v1/organizations/rbac_groups/{rbac_group_id}
```

This beta endpoint is called Update RBAC Group.